**When a retry does not fix the Microsoft Graph connection**

Suppose you retried and the Claude for Outlook add-in still reports "Couldn't connect to Microsoft Graph". The person to contact is your Microsoft 365 administrator, and the question for them is whether Microsoft Graph consent has been granted for the tenant. What you send depends on what the setup screen displays: the error text when you see "Copy error for support", or the link when you see "Copy link for your admin".